**What an AgentCore Gateway controls for a Bedrock agent**

An AgentCore Gateway is the MCP server in Claude Managed Agents on Amazon Bedrock (beta). The agent refers to it by its Amazon Resource Name (ARN), where the Claude API guides would use a URL. The gateway has two further responsibilities: it holds the credentials for its tools, and it sets the names of those tools. Credential vaults, a Claude Managed Agents feature, are not available on Amazon Bedrock.